**Matching an activity row to a person**

Each per-member row of Claude Enterprise analytics has to be tied back to someone, and two values do that: an email address (`email_address`) and a tagged identifier in the form `user_...` (`id`). They sit next to a `type` field fixed at `"user"`. A row that aggregates several users has no single person to name, so code that reads it should expect null there. The object holding these values is `user`, returned by List User Activity (`GET /v1/organizations/analytics/users`), a beta Claude API endpoint that requires the `read:analytics` scope.